Given a `capp_` Bundle ID, a program can fetch the GitHub repositories that a Claude Tag Bundle lets Claude write to or only read, and it can replace them. One request returns both lists. A replacement keeps any list that isn't sent and drops every entry missing from a list that is. These get and update operations are the Bundle repositories endpoints, which belong to the Claude Tag API. They are in beta (header `experimental-claude-tag-2026-10-21`), and organizations outside Claude Enterprise can't use them.